**Why does my Go loop for Claude Managed Agents keep running after I `break` on the idle event? Also, which idle events should end it?**

A bare `break` inside a Go `switch` leaves only the switch. Label the loop and use `break tail`. As for which events qualify, look at `StopReason.Type`: `"requires_action"` means that the session is waiting on you, so keep streaming and answer each paused call at its own event. Any other stop reason ends the loop.

```go
tail:
for stream.Next() { // stream from client.Beta.Sessions.Events.StreamEvents
    event := stream.Current()
    switch event := event.AsAny().(type) {
    case anthropic.BetaManagedAgentsSessionStatusIdleEvent:
        if event.StopReason.Type != "requires_action" {
            break tail
        }
    }
}
```

`event.AsAny()` yields the concrete event type, which gives access to `StopReason` in the `BetaManagedAgentsSessionStatusIdleEvent` case.